**Using Claude Code with Amazon Bedrock powered by Mantle**

Amazon Bedrock powered by Mantle became a supported option for Claude Code, the terminal coding agent from Anthropic, with release 2.1.94. It heads that version's list of changes in the anthropics/claude-code changelog. Users enable it through their environment by setting `CLAUDE_CODE_USE_MANTLE=1`.